**What a ZDR or HIPAA organization has to screen out itself**

Don't count on the Claude API to block a feature that your data arrangement excludes. Under HIPAA readiness, Legacy zero data retention (ZDR) or the beta Enterprise Frontier Safeguards ZDR, a request can succeed while still using something ineligible. Among the platform features of the Messages API, seven fail both the ZDR and HIPAA tests: uploads through the Files API, batch processing, programmatic tool calling, Agent Skills, the MCP connector, MCP tunnels, and the dynamic filtering used by newer web search and web fetch versions.